**Q: Which data-handling setting gives Security posture attestations the shortest storage time: CMEK, ZDR, or the HIPAA-ready plan?**

None of them shortens it. Anthropic stores attestations from the Security posture page in claude.ai under customer-managed encryption keys (CMEK), under zero data retention (ZDR) for Claude Code, and on a HIPAA-ready Enterprise plan. No setting among these reduces how long Anthropic stores an attestation's fields (control, value, dates, attesting account) or a saved comment (the written answer). With ZDR for Claude Code, both parts are stored. The settings differ in other ways: CMEK encrypts the comment, but not the fields, with your key once that key takes effect, and a HIPAA-ready Enterprise plan usually prevents comments from being saved.